**Q: I'd like to get better at writing prompts for Claude and I learn best from tutorials. Is there more than one? I'd rather not start with anything heavy.**

Two prompt engineering tutorials are named in the evaluation set of the Claude Cookbook guide on retrieval augmented generation (July 2, 2024). One is a GitHub tutorial that covers prompt engineering concepts and illustrates them with examples. The other is delivered in Google Sheets and is described as a lighter-weight version.

Since you want something light, the Google Sheets version fits your request. The GitHub tutorial is the one to pick for working through the concepts with examples. Both descriptions date from July 2024.